**Suppose I left out a condition in one of the trust policies I wrote for EFS storage. Will the Console point it out?**

Don't count on it. **Test setup**, the check in the Claude Console's **Connect storage** dialog, doesn't read the trust policy or the permissions of any IAM role. That applies to all seven roles in Enterprise Frontier Safeguards (EFS, in beta) customer-owned storage on Amazon S3.

If you built the roles through **Your own tooling**, the comparison is your job. For every role, put its trust policy and permissions next to the CloudFormation template's version. In the trust policy, only the external ID should have been set. In the permissions, your own values, such as region and KMS key ARN, replace the template's references.